# Writing a Local Lint Function for Claude Tag Domain Bodies

Catching a malformed domain entry before it is sent saves a round trip. A domain entry is an allow or block rule in a Claude Tag Bundle, managed through the Claude Tag API (beta, Claude Enterprise only). The plain Python function below uses no SDK and inspects the JSON body for a new entry.

```python
def lint(body):
    problems = []
    hosts = body["match"].get("hosts")
    kind = body["action"]["type"]
    if not hosts:
        return ["hosts is required"]
    for host in hosts:
        if host == "*":
            if kind != "allow" or len(hosts) > 1:
                problems.append("* needs an allow entry with no other host")
        elif ":" in host or "/" in host:
            problems.append(f"{host}: remove scheme, port or path")
        elif "." not in host:
            problems.append(f"{host}: name has no dot")
        elif host.startswith("*.") and "." not in host[2:]:
            problems.append(f"{host}: wildcard over a top-level domain")
    return problems
```

Each branch mirrors a rule. Allow and block entries both require `hosts`. The match-everything host `*` is unavailable to block entries and must stand alone in an allow entry. The API refuses dotless names like `localhost` and wildcards like `*.com`, and a host may not include a scheme, port or path. The forms the API accepts are `example.com`, `*.example.com` and `*`.

The function ignores a missing `path_patterns` on purpose. Leaving it out matches every path for either action, as does `null`. Typed clients name the field `pathPatterns` (Java, PHP) or `PathPatterns` (C#, Go).

A clean result does not prove that Claude can reach the destination. In an environment hosted by Anthropic, allow entries grant no access to private network addresses, to SSH or other non-HTTP protocols, or to HTTPS on ports other than 443.